Comments in Claude Docs serve both collaborators and Claude. To leave a note for the people you work with, select text in the doc and add a comment. To ask Claude for an edit, mention @Claude in the comment. Claude then replies in the comment thread, makes the change to the doc, and explains what it did and why.